Every hour, a logistics company's sync job downloads all staff records from Claude Academy, Anthropic's course site, and compares them with the previous download to find a handful of new completions.

The Admin API can narrow the request. The job stores the largest `updated_at` value it has read and passes it as `updated_at_gte` on the next run. In the Python SDK:

```python
client = anthropic.Anthropic()

last_updated_at = "2026-10-08T18:04:10.250000Z"

enrollments = client.organization.academy.enrollments.list(
    updated_at_gte=last_updated_at,
    order_by="updated_at",
    order="asc",
    limit=1000,
)
```

The result lists the enrollments (each one member's record in one course) that changed since that time, and it can also include some unchanged ones. The job then saves the new largest `updated_at`. The request needs an Enterprise Admin API key with the `read:academy` scope, in a Claude Enterprise organization without HIPAA readiness enabled.